Every entry that comes back from a bulk Claude job gets written straight into a cocktail app's recipe table, and the import crashes whenever an entry holds no recipe.

The importer needs to read the outcome first. With the Message Batches API, which processes Messages requests asynchronously, each retrieved result has a `result` field that reports one of four outcomes for its request:

- `succeeded`
- `errored`
- `canceled`
- `expired`

The developer branches on that field. Entries marked `succeeded` go into the recipe table. Entries marked `errored` arrive with additional error information, which the app logs so that someone can see what went wrong. Entries marked `canceled` or `expired` are set aside with their `custom_id`, the identifier given to each request, so the app knows which recipes are still missing.